**Q: Checking something on Claude Managed Agents: once I define a graded goal for a session, the agent just starts, and I don't send a chat message as well?**

Correct. The feature is called outcomes, and it turns a session from a conversation into graded work. Send `user.define_outcome` after creating the session and the agent starts immediately, with no separate `user.message` needed. To create and start in a single call, pass it as the one `user.define_outcome` in the session's `initial_events`.

The event has three fields. `description` states the task. `rubric` is required and holds the checks the work is graded against. `max_iterations` is optional, defaults to 3 and can be at most 20.